To pass a search result to a Claude model in a beta Messages API request, supply its text as an array of text blocks in `content`, together with a `title` string and a `source` string. The `source` here is a plain string, unlike the object that image and document blocks use. A `citations` config and `cache_control` may be included but are optional. The block that holds these fields is typed `"search_result"`.

```json
{
  "type": "search_result",
  "title": "Office hours",
  "source": "https://example.com/hours",
  "content": [{"type": "text", "text": "The office opens at nine."}],
  "citations": {"enabled": true}
}
```